A team lead at a logistics firm is setting up the skeleton of a Claude Code plugin catalog before anyone has written a plugin. He wonders whether he needs a dummy entry and filler text to avoid errors. His `.claude-plugin/marketplace.json` holds only this:

```json
{
  "name": "logistics-tools",
  "owner": { "name": "Platform Team" },
  "plugins": []
}
```

No dummy entry is needed. `claude plugin validate <path>` reports problems as Errors or Warnings, and both gaps here are Warnings. The empty `plugins` array gives `Marketplace has no plugins defined`. The missing top-level `description` gives `No marketplace description provided. Adding a description helps users understand what this marketplace offers`.

He can add a one-line `description` now to clear the second message. The first one goes away once `plugins` has an entry.